A business school student writing about finance software is stuck on one question: if AI keeps improving, what will set one expense vendor apart from another? Brex, the platform for corporate cards, spend management, banking and travel, has a stated belief she can cite. According to Anthropic's case study on Brex and Claude in Amazon Bedrock, Brex believes that as AI advances, the differentiating value in spend management will shift away from software features and toward three things: compliance expertise, partnerships and intelligent automation.

The case study says that Brex's collaboration with Anthropic and Amazon Web Services (AWS) aligns with this belief, and it names these as areas where Brex excels. In her paper, the student should attribute the shift to Brex as its forecast and attribute the link with the Anthropic and AWS collaboration to Anthropic's case study.